Rapid demand and widespread adoption followed when a design and collaboration company with more than 5,000 employees gave its teams access to Claude, Anthropic reports in one of its customer stories. Users spanned roles from engineering to product management. The company is Canva, listed under the Asia Pacific region, and the product it provided to staff was Claude for Work, which the story files under the Enterprise plan.